**Restricting the per-user report to a Claude Tag spend category**

Usage of Claude Tag, which is Claude in Slack, is classified into spend categories named `engaged`, `proactive`, `scheduled`, `monitoring` and `dm`. A Claude Enterprise organization can ask for per-user token usage in only some of these categories. Anything that lacks a category is excluded once such a restriction is applied, because it can never match. The parameter that applies it on the legacy Claude API endpoint `GET /v1/organizations/analytics/user_usage_report` is the array filter `claude_tag_categories[]`.